A new engineer follows a teammate's old setup notes, which say only "add the community add-ons from the terminal." She needs to know which commands were meant and whether they are still a good idea.

For Claude Code, the README of anthropics/claude-plugins-community gives two commands. The first adds the marketplace, and the second installs a plugin from it, with `<plugin-name>` replaced by the plugin's name:

```bash
claude plugin marketplace add anthropics/claude-plugins-community
claude plugin install <plugin-name>@claude-community
```

The install suffix is `@claude-community`, which differs from the repository name. The same README warns that the repository is deprecated and will be archived and then deleted, and that plugins installed from this marketplace may stop loading. It directs users to find plugins at claude.ai/plugins instead.